With the Admin API, a Claude Platform developer can script the part of customer-managed encryption key (CMEK) setup that happens in Claude: adding an AWS KMS key and attaching it to a workspace. It stands in for the manual steps on the Claude Console's Data retention page. The key itself, with its key policy, is created in AWS beforehand. Check any such script carefully, because attaching a key to a workspace can't be undone.